**Our system isn't in Claude's connector directory and Zapier doesn't have it either. Are we stuck?**

Not if it can email or drop a file on a schedule. For that case, the build-connector skill in Anthropic's Small Business plugin uses a scheduled export, set up in three steps:

1. Configure the export in your system, daily, to a specific address.
2. Watch that inbox for the file.
3. Parse the file and use it.

The skill calls this path underrated: no tokens expire, no rate limits apply, and no API changes can break it. For a once-daily need, it says the export is often strictly better than a live integration. The weaknesses are latency and quiet failure if the file stops arriving.